**Quicker responses for a team on Google Cloud**

A game studio uses Claude Code through Claude Models on Google Cloud (Anthropic managed). During a deadline week, a gameplay programmer makes dozens of small edits with Opus 5.5 and wants the replies to arrive sooner without moving to another model.

Fast mode fits. Claude Code 2.1.352 (December 17, 2026) added it on Claude Models on Google Cloud (Anthropic managed) for Opus 5.5 and the newest Fable. He turns it on with a slash command in his session:

```
/fast
```

Two limits came with the addition. It was not available in Claude Desktop, so a colleague working there cannot use it on this provider. And if fast mode is refused, Claude Code falls back to standard speed.